**Two calls in one Claude turn: a quick lookup and a video render set up as an async tool. The render reports back more than once. Which of those results have to travel together?**

Only the first result of each call. Async tools are an optional Claude API feature for slow custom tools. With parallel tool calls, the usual rule is that all `tool_result` blocks for one assistant turn share a single user message. For async tools, that rule covers each call's first `tool_result` block.

So the next user message holds the lookup's result together with the render's first block. Any later blocks from the render, while that call is still running, go in later messages. Splitting the two first blocks across separate user messages is the mistake to avoid, because it reduces parallel tool use.